rust-analyzer-lsp, Anthropic's Rust language server plugin for Claude Code in the anthropics/claude-plugins-official repository, gives Linux users package manager commands for installing rust-analyzer. Its README shows one command for Ubuntu/Debian and another for Arch Linux:

```bash
# Ubuntu/Debian
sudo apt install rust-analyzer

# Arch Linux
sudo pacman -S rust-analyzer
```

Both are alternatives to rustup, which the README marks as the recommended method.